Someone on a veterinary scheduling assistant's team proposes giving failed token renewals a 15-second second chance, and the timing numbers are scattered across three files. The assistant bills clinics through Linked billing on Claude Platform OAuth (beta), where each clinic has its own access and refresh token. Anthropic's Python refresh sample gathers these settings in one place:

```python
import httpx2  # comes with the Anthropic SDK

TOKEN_URL = "https://auth.claude.com/v1/oauth/token"
CLIENT_ID = "clid_01ABcDeFgHiJkLmNoPqRsTuV"
JWT_BEARER = "urn:ietf:params:oauth:client-assertion-type:jwt-bearer"
REFRESH_MARGIN_SECONDS = 600
REQUEST_TIMEOUT = httpx2.Timeout(10, connect=2)
SECOND_REQUEST_DEADLINE_SECONDS = 4  # keep this under the 10-second read timeout
```

`CLIENT_ID` is the app's own `clid_` ID. Tokens are refreshed once under 600 seconds remain, with 2 seconds to connect and 10 for an answer. The 15-second proposal breaks the design: the second-request deadline has to stay below the 10-second read timeout, so that a request that timed out, and might still be running, is never sent again.